# Comparing history strategies when an async call is running at compaction

Suppose an agent on the Claude Messages API started a database migration through an async tool, and the migration's latest `tool_result` still shows `status: "running"` when threshold compaction (beta, `compact_20260112` edit) produces a `compaction` block with a summary. Each way of building the next request has a different outcome.

| Strategy | Outcome |
|---|---|
| Drop everything before the block | The migration's later results have no call to pair with, and the request returns the `unexpected tool_use_id` error. |
| Replace the list with the block and the last three messages | Not safe here, because the call needs the original messages. Keep the list, append the response and continue the request. |
| New message thread from the block, with the call's turns added after it | The thread has no record of running calls and can't accept the later results. |
| New message thread with the earlier messages left before the block | The API serves the create request, stores no thread and gives no notice. Continue requests return 404 errors. |
| Full conversation without `thread`: earlier messages, then the block, edit included | The migration accepts its later results as usual. |

Only the last row works. Claude keeps receiving the migration call and its latest result, and because the block has a summary, those two items are all that the retained messages add to input tokens. The messages stay in place even after the migration finishes.

An agent that was on a message thread (a stored, append-only conversation) returns to one at a later block that has a summary and no running call.

The three-message strategy has a second condition, apart from running calls: skip the replacement when one of those messages has a `tool_result` for a call made before them.